**My hotel tool only accepts 1 to 4 guests and a real date. Is strict mode limited to checking types like string versus integer?**

It goes further than types. With `strict: true` on the Claude API, the `input_schema` can restrict values too. Use `"format": "date"` on a string field such as `check_in` or `departure_date`, and an `enum` to list the allowed integers. Here is a Python tool definition:

```python
{
    "name": "search_hotels",
    "strict": True,
    "input_schema": {
        "type": "object",
        "properties": {
            "city": {"type": "string"},
            "check_in": {"type": "string", "format": "date"},
            "guests": {"type": "integer", "enum": [1, 2, 3, 4]},
        },
        "required": ["city", "check_in"],
        "additionalProperties": False,
    },
}
```

When the stop reason is `tool_use`, the call's `input` strictly follows this schema, so a `guests` value is one of the four listed integers. Strict mode supports standard JSON Schema with some limitations.